**Letter to a new teammate: what to verify about expected answers**

Welcome to the team. You will maintain the eval for our Claude API invoice-extraction prompt, so here is how we treat its reference answers, also called gold or ground truth.

Each reference gets two checks, and neither replaces the other. First, feed the reference to the grader and confirm that it passes. Second, sample ten cases and work out the expected answers yourself, independently of the stored ones. The first check shows that the case has a passing solution. The second shows that the label is right.

We do both because a poor score is not always the model's doing. When every variant we try scores 0% on a case, the case is more often broken than hard. Wrong labels are quieter: they cap the accuracy we can measure, for reasons unrelated to the model. Borrowing a well-known dataset offers no protection, since widely used benchmarks routinely carry meaningful label error.

Ask where each reference came from and store the answer as a tag. There are three possibilities: human-written, human-verified, or a model's outputs, in which case the tag also names the model. That last origin matters because scoring by match against model-generated references rewards imitating that model, which is different from being right.

Finally, read the success criteria and picture two independent domain experts looking at the same output. They should agree on pass or fail. "Write a good summary" leaves room for reasonable disagreement, so its score reflects grader opinion as much as model capability. Watch for both extremes of specification: a required output, filename or format left unstated, or a prompt written as a step-by-step recipe that leaves the model nothing to decide.